**Q: Our servers authenticate with Kerberos and SSH certificates, and we keep a lot in `ssh_config`. Will Code sessions in Claude Desktop pick that up?**

Set `sshTransport` to `system-openssh`. With that value, Claude Desktop on 3P (the key exists since version 1.52386.0) connects Code sessions through your OpenSSH client, so that client's own Kerberos, certificate and `ssh_config` support applies. The `sshClientPath` key determines which `ssh` program runs.

The program must be OpenSSH 7.6 or newer, and on Windows it normally must be Win32-OpenSSH 9.4 or newer. One fallback remains even with `system-openssh`: if `sshClientPath` is unset and a Windows device has no usable client, the app uses its built-in SSH library instead.